A manager at a market research agency is reorganizing. A new analyst is joining, a colleague has asked to open a published report, and one dashboard may move to a different owner. He wants to know whether the plugin his group uses for publishing from Claude covers people and ownership as well as pages.

Spacefast, listed in the Claude marketplace, includes tools for teams, access and transfers. They pair up by subject. For team membership, the listing shows `acceptTeamInvitation` and `addSubTeamMember`. For access, it shows `approveSpaceAccessRequest` and `checkSpaceGrantAccess`. For transfers, it shows `acceptSpaceTransfer` and `cancelSpaceTransfer`. The word "Space" in these names refers to the Spaces that a team publishes and manages through a connected Spacefast account. The access tools sit alongside the listing's statement that a user can "choose who can open it".